Showing users what happens between tool calls, or showing them the model's thinking, calls for summaries on Claude Opus 5.6. This matters for Messages API code arriving from Claude Sonnet 5 or 5.5, or from Claude Opus 4.1, 4.5, 4.6, 4.7, 4.8, or 5. Such code must also process thinking blocks in each response and account for the tokens they use. The setting that requests the summaries is `display` (Ruby: `display_`; C#, Go: `Display`).